**Q: The MCP Inspector image already sets `DANGEROUSLY_BIND_ALL_INTERFACES=true`, so network exposure is clearly accounted for. Can I shorten the mapping to `-p 6274:6274`?**

Don't shorten it. The image sets `DANGEROUSLY_BIND_ALL_INTERFACES=true` because a container has to bind the wildcard address to be reachable through `-p` at all. That setting covers the container's interfaces, not the host's.

Host exposure is decided by the `-p` mapping. A bare `-p 6274:6274` publishes on every host interface. That puts two things on your local network: the MCP Inspector's backend, which spawns processes, and the page that discloses its session token. Keep the `127.0.0.1:` prefix on every port you publish:

```bash
docker run --rm -p 127.0.0.1:6274:6274 ghcr.io/modelcontextprotocol/inspector
```